`/aso-analysis` is an older command name in the AppFollow AI Toolkit plugin from the Claude marketplace. The command was renamed to `/keyword-tracking`, which tracks an app's keywords over time. The old name is still listed as an alias, with the notice "This alias will be removed in a later release."